**Styled Markdown pages and a watch limit of 10**

A title header, document typography and syntax-highlighted code were what a Markdown file gained when published as an artifact from Claude Code 2.1.271 (September 14, 2026) onward, since it now rendered as a styled document page. In that same version, one session could track as many as 10 published artifacts simultaneously for republishes made somewhere else, double the earlier limit of 5. That second change was an improvement to artifact watching.